On Sunday evening, a fourth-grade teacher looks at her list for the week: a science lesson to plan, a class newsletter to write, practice problems to prepare. She has an AI tool available but isn't sure which jobs to hand over and which to keep.

That choice has a name in the 4D Framework for AI Fluency, the four-competency model in Claude Academy's AI Fluency for K-12 Educators course. Delegation means deciding what work should be done by humans and what work should be done by AI. To practice it, she goes down her list and decides, for each item, whether it belongs to her or to the AI. Delegation is one half of the Delegation-Diligence loop, which guides higher-level decisions about when to use AI. The other half, Diligence, is taking responsibility for how she uses it.